**One enum for tool result types, or two?**

*I've started a type with the values first, running, late and final for async tools on the Messages API. Something feels off about it.*

Those four values answer two different questions, so use two fields. Timing says when the block is sent: a first result is in the `user` message right after the call, and a late result comes afterward. Effect says what the block does: a running result (`status: "running"`) leaves the call open, and a final result (any other `tool_result`) ends it.

| | Running | Final |
| --- | --- | --- |
| First | Makes the call async | Ends the call at once |
| Late | Progress update | Ends the async call |

Async tools work on Claude Opus 4.8 and newer models, with no beta header.